**On Claude Fable 5.2 with a human in the loop: 1-hour prompt cache, or refresh the 5-minute one?**

Pause length decides it, and the rule covers Claude Fable 5.1 too. When pauses run for minutes, keep the 5-minute cache warm with keep-alive requests (extra requests that refresh it). When pauses run toward an hour and few go over, use the 1-hour duration. Cache reads on both models cost 0.025x the input price.

In Anthropic's tests on Claude Fable 5.2, keep-alive requests cost about 4.5% to 19% less than the 1-hour cache, with 10% of turns paused and with a 6-minute pause before every turn. The 1-hour cache won only with a 45-minute pause before every turn, by about $0.12 USD on a session of 5 bug reports.